# Decision guide: which route to take on Anthropic's education contact page

Anthropic keeps a contact page for education on claude.com, at https://claude.com/contact-sales/education-plan. Its heading is "Contact Anthropic’s Education team", and it addresses two kinds of visitor: academic institutions and students. The route to take depends on which of the two you are.

**If you are getting in touch on behalf of an academic institution:** contact the Education team. This is the Anthropic team that institutions can reach through the page to find out how the company forms partnerships with them. The invitation reads, "Connect with us to learn more about how Anthropic partners with academic institutions".

**If you are a student:** look under the label "For students:", where Anthropic lists two options.

1. To become a Claude Campus Ambassador, you apply. The page words this option as "Apply to be a Claude Campus Ambassador".
2. To become a Student Builder, you sign up. The page words this option as "Sign up to be a Student Builder".

**Summary of the choice**

| Who you are | What you want | What to do |
|---|---|---|
| An academic institution | To learn how Anthropic partners with institutions | Contact the Education team |
| A student | The Claude Campus Ambassador role | Apply |
| A student | The Student Builder role | Sign up |